Students onboarding through `/ramp` and the skills of the legal-clinic plugin all need one common picture of how a given law school clinic operates. That picture is kept in `~/.claude/plugins/config/claude-for-legal/legal-clinic/CLAUDE.md`, a file whose contents include `## Who's using this` and `## Available integrations`. The skill responsible for writing it is cold-start-interview, the professor's setup interview in the legal-clinic plugin of Anthropic's claude-for-legal repository.